The commerce agents blueprint from Anthropic, announced on Sep 2, 2026, covers two kinds of agent built with Claude. The first is a shopping agent, which acts for the customer. The second is a merchant agent, which acts for the store. The two are distinguished by the party that each one represents, and the blueprint serves as a working reference for building both.